The `"query"` value of `input_type` marks a text sent to a Voyage AI embedding model as search text. Before the vector is computed, Voyage AI attaches the prefix `"Represent the query for retrieving supporting documents: "` to the front of the input. This Python call with the `voyageai` package sends only the question:

```python
import voyageai

vo = voyageai.Client()
query_embd = vo.embed(["Who wrote Hamlet?"], model="voyage-4", input_type="query").embeddings[0]
```

What gets embedded is "Represent the query for retrieving supporting documents: Who wrote Hamlet?".